When a request to read a message comes back with a 404 error, a platform that offers Enterprise Frontier Safeguards (EFS) to its customers should ask which party holds the bucket. With a customer-held bucket, the customer is the one who reviews it. With a platform-held bucket, the platform can check there itself, and the item to find is the message's Transcript.